AWS may refuse `AssumeRoleWithWebIdentity`, Google Cloud's token exchange may turn down Claude's identity token, or your authorization server may return an error for the grant. Your own logs can explain such a refusal, while the message Claude shows gives no cause. In Claude Tag's federated agent access, these refused exchanges are the most common source of HTTP 502 with a reason starting `injection failed ("<connection name>")`, and one of them is the cause whenever the reason says the sign-in was refused.